An endpoint manager at a furniture retailer likes laptops to carry as little leftover state as possible. He has been considering a nightly cleanup job to strip the settings that Claude Desktop saves locally after downloading them.

The Enterprise Admin Console has a switch for this. He opens **Organization settings**, goes to the **Telemetry & updates** page under **Desktop 3P**, and turns on **Keep only your organization ID and restrictions on disk**. The configuration copy on each device then holds only the organization ID and restrictions. Releases before Claude Desktop 2.7032.0 ignore the switch and keep the whole configuration except secrets. The switch has two side effects. From the first launch after a device trims its copy, the app sends no crash reports to Anthropic. The sign-in screen also can't show the organization's name until the configuration has downloaded.